"Always ask" is a setting that a user can apply to an individual connector tool in Claude. Connectors link Claude to apps such as Gmail, Google Drive, or Slack. When a tool is set to "Always ask," Claude is built to ask before each use of that tool. It is offered in addition to the Auto and Manual permission setting in the message box, which applies to a whole conversation.